# Reference card: `"error"` versus `"drop_block"` for `prefix_mismatch_behavior`

On Claude models that run the prefix check, such as Claude Fable 5.1, `thinking.block_binding.prefix_mismatch_behavior` controls what a request does when a sent-back thinking block doesn't match the conversation that produced it. The setting is in beta under the `thinking-binding-controls-2026-08-01` header. It is useful after Claude API compaction, when turns are kept behind the compaction block.

| | `"error"` | `"drop_block"` |
| --- | --- | --- |
| Typical use | Tests | Production |
| A block fails the check | 400: the block is bound to a different conversation | Request succeeds |
| Locating the block | Message begins with the path of the first failed block | Entry in `input_transformations` with `reason: "prefix_binding_mismatch"` |

**With `"error"`**, success has two parts: a 200 status and an empty `input_transformations` array. Together they show that no thinking block failed or was dropped. In the Python SDK, this value goes to the `thinking` argument of `client.beta.messages.create`:

```python
from anthropic.types.beta import BetaThinkingConfigParam

thinking: BetaThinkingConfigParam = {
    "type": "adaptive",
    "block_binding": {"prefix_mismatch_behavior": "error"},
}
```

**With `"drop_block"`**, a 200 alone says nothing about lost reasoning. Look at the `path` of each listed entry. A path located in a kept turn signals that one of the conditions for that turn's thinking didn't hold, for example unchanged `system` and `tools`.

**Other SDKs.** Java and PHP spell the names `blockBinding`, `prefixMismatchBehavior` and `inputTransformations`. C# and Go use `BlockBinding`, `PrefixMismatchBehavior` and `InputTransformations`.

**Model exception.** Claude Sonnet 5.5 and Claude Haiku 5.5 support `block_binding` only when the thinking type is `"adaptive"`.